**Q: Do I also need to write "file X downloaded" in my result text? I worry that zoom or screenshot results would swallow the event.**

You can skip that. For the browser use tool (`browser_toolset_20260801`), the API converts each download entry in your `browser_state` block's `state_changes` into one line, preserving entry order:

```text
Download completed with download_id: dl-1, URL: "https://example.com/pricing/price-list.csv". Saved to "/home/user/downloads/price-list.csv". Size: 48213 bytes.
```

These lines come after your text and a blank line, ahead of any `Tab Context` footer (the API's tab summary). All member results carry them, `zoom` and tab-management results included. An image-only `screenshot`, or another result lacking a `text` block, receives the lines as a separate text block, and the footer follows as it would on any result with text.